**Where to explain a tool's purpose to Claude**

Three pieces of information help Claude understand a function offered to it as a tool: the job the tool performs, the situations that call for it, and the result it gives back. About 3-4 sentences is the target for covering them. This text belongs in the `description` field of the tool specification, next to `name` and `input_schema`. Because Claude's understanding of the tool depends heavily on this field, it is treated as a crucial part of the definition.